A Claude Code plugin's README should state which permissions its OAuth-based Model Context Protocol (MCP) server requires, according to the authentication reference in the plugin-dev toolkit's mcp-integration skill. Its sample README lists three Asana permissions: reading tasks and projects, creating and updating tasks, and accessing workspace data. The server decides which permissions it needs, and they are shown to the user at consent time. These permissions are the OAuth scopes.